A cloud engineer handed a generated codebase has two questions: where are the AWS resources declared, and where are the browser tests? The Canopy build plan, which specifies a JIRA-like app in Anthropic's archived `riv2025-long-horizon-coding-agent-demo` repository (built for AWS re:Invent 2025), fixes those locations in its monorepo layout under `generated-app/`.

The CDK stack is `infrastructure/lib/canopy-stack.ts`, and it defines API Gateway, Lambda, DynamoDB and S3/CloudFront. The CDK app entry point is `bin/canopy.ts` in the same workspace. End-to-end tests live in `e2e/`, which holds `playwright.config.ts` and two Playwright test files under `tests/`: `api.spec.ts` and `app.spec.ts`.

At the root sits `tsconfig.base.json`, the shared TypeScript configuration, which is strict and set to ES2022. The files `claude-progress.txt` and `tests.json` are also at the root.